**Q: Who runs the MCP Server Card Working Group? I figured it was all Anthropic staff.**

Leadership is shared between people from two organizations. The Model Context Protocol's Server Card Working Group has two Leads: David Soria Parra of Anthropic (GitHub handle @dsp-ant) and Sam Morrow Drums of GitHub (@SamMorrowDrums). Both serve a 6-month term that ends on Aug 14, 2026. The charter's membership list adds a third person, Tadas Antanavicius (@tadasant), at the level of WG Member rather than Lead, with no organization given. Those three names make up the membership listed in the charter, which was first recorded on 2026-03-26.